A platform engineer is preparing a fresh build container for Claude Code. The container has no SSH key for GitHub, yet it must fetch plugins hosted there. It also signs in through workload identity federation, under a rule that covers several workspaces, and he wants the token tied to just one of them.

Claude Code 2.1.141 added an environment variable for each problem. `CLAUDE_CODE_PLUGIN_PREFER_HTTPS` makes Claude Code clone GitHub plugin sources over HTTPS instead of SSH. It is intended for environments without a GitHub SSH key, such as his container.

`ANTHROPIC_WORKSPACE_ID` applies to workload identity federation. When the federation rule covers more than one workspace, this variable scopes the minted token to a specific workspace. He sets both in the container's environment.